Before he writes any parsing code, Tomasz, a backend engineer at a travel booking firm, likes to define a typed structure for each reply that his service will receive. He has reached the call that removes a Skill from the Claude API and needs to know which fields to declare.

The Delete Skill endpoint, `DELETE /v1/skills/{skill_id}`, returns a `DeletedSkill` object with three fields. The `type` field names the kind of object that was deleted, and for Skills its value is always `"skill_deleted"`, so Tomasz can declare it as a constant. The `skill_id` field is a string holding the ID of the deleted Skill. The third field, `id`, is also a string, but it is deprecated and always has the same value as `skill_id`. His code should read `skill_id`.